**Code review: the dispatcher in a Wolfram Alpha tool integration**

The code under review comes from the Claude Cookbook recipe of April 3, 2024 that offers the Wolfram Alpha LLM API to Claude as a tool. It is Python, uses the `anthropic` SDK, and sets the model to `claude-haiku-5-5`.

```python
def wolfram_alpha_query(query):
    encoded_query = urllib.parse.quote(query)
    url = (
        f"https://www.wolframalpha.com/api/v1/llm-api?input={encoded_query}&appid={WOLFRAM_APP_ID}"
    )
    response = requests.get(url, timeout=30)
    if response.status_code == 200:
        return response.text
    else:
        return f"Error: {response.status_code}: {response.text}"

def process_tool_call(tool_name, tool_input):
    if tool_name == "wolfram_alpha":
        return wolfram_alpha_query(tool_input["search_query"])
```

**Comment 1: the arguments match what Claude sends.** Claude asks for a tool through a content block with `type='tool_use'`. In the recorded output that block had a `name` of `wolfram_alpha`, an `input` such as `{'search_query': 'square root of 1764'}`, and an `id` beginning with `toolu_`. The dispatcher checks the tool name and reads the `search_query` key, which agrees with that shape.

**Comment 2: the response text is returned unfiltered.** `wolfram_alpha_query` hands back `response.text` whole, and in the recorded runs Claude did the condensing. The square root result listed 42, a number line, both roots and plots, and Claude's final response was the short sentence "So the square root of 1764 is 42."

**Comment 3: one code path serves every example.** The recipe's example usage sends three kinds of question through these same two functions: a general knowledge question on the 5 largest countries by population, a mathematics question on the square root of 1764, and a scientific data question on the distance between Earth and Mars.